Priya leads testing for a company that sells event-booking software. Before approving an agent to walk through the booking site, she asks the developers two things: where will the agent operate, and what parts of a page will it be able to read?

The developers plan to use Anthropic's browser use tool, the client toolset `browser_toolset_20260801`, so both questions have specific answers. The toolset works inside the viewport, meaning the visible page area, of a browser that the team's own application hosts. It reads four things there: the page's accessibility tree, its elements, its forms and the browser's tabs.

For Priya's booking site, the agent can therefore read a registration form directly as a form and can read the tabs in the browser, instead of working from pictures of a whole desktop. The toolset is for API accounts.